**How to review your Claude Code configuration after updating to 2.1.323**

Claude Code is Anthropic's agentic coding tool. Version 2.1.323 altered how it treats two settings and two environment variables, so an existing configuration deserves four checks.

1. **Look for `subagentStatusLine` in your settings files.** This setting was removed in 2.1.323, and subagent rows now always use the default look. A settings file that still holds the key loads as before, so leaving the key in place does not stop the file from loading.

2. **Check plugins for an `agent` setting.** A plugin's `agent` setting is deprecated as of 2.1.323. It still applies, but it now produces a warning in three places: at startup and in the output of these two commands.

   ```bash
   claude plugin list
   claude plugin validate
   ```

3. **Reconsider `CLAUDE_CODE_OVERLOADED_RETRY_MAX_DELAY_MS`.** The largest value of this environment variable was 64000 before the release and is 300000 in 2.1.323. If you set it to 64000 only because that was the ceiling, you can now go higher:

   ```bash
   export CLAUDE_CODE_OVERLOADED_RETRY_MAX_DELAY_MS=300000
   ```

4. **Note the narrower reach of `CLAUDE_AUTOCOMPACT_PCT_OVERRIDE`.** This check matters only for Anthropic-hosted cloud sessions. There, the variable stopped applying to auto-memory extraction and, in some sessions, to the `/btw` command. The main conversation still follows the value that you set.

Of the four, only the `agent` setting is described in the changelog as producing a warning.